Two review functions come with the Plugins API for Claude Enterprise. First, the API lets an admin download the files that make up a plugin version in order to review them. Second, it lets an admin check the contents of a Git marketplace before connecting that marketplace. Both sit alongside the API's functions for listing and publishing plugins, and the API is available to eligible Claude Enterprise organizations.